An access token with the `org:admin` scope is the credential for every Admin API request that sets up customer-owned storage on Google Cloud Storage. Customer-owned storage is part of Enterprise Frontier Safeguards (EFS), a Claude Platform beta, and it keeps a workspace's Sealed Safety Data in a bucket in your own cloud account. The scope alone isn't enough, because the account that the token belongs to must also have the admin role. Both requirements hold whether you send the requests with cURL, the `ant` CLI or an Anthropic SDK.